**Coordinates in `computer_toolset_20260801` input**

Coordinates that reach a computer toolset driver in the Anthropic TypeScript SDK (a `BetaAbstractComputerToolset20260801` subclass, beta) are always in pixels of the full screenshot. They do not refer to the display or to a `zoom` image. The driver has three duties as a result: scale them to display pixels, report `cursor_position` back in screenshot pixels, and keep the capture size fixed for the session. Write scaled values into a new array, because the arrays in `input` are shared with the message history.